Rafael administers a render farm and plans to run a cleanup agent with prompts disabled on a machine holding finished work. He reasons that a catastrophic delete would always come back to him for confirmation.

That assumption is too strong for the Claude Agent SDK's `bypassPermissions` mode. A removal that Claude Code recognizes as targeting a critical path, such as `rm -rf ~`, does go to the `canUseTool` callback, where his application handles calls needing approval. Three conditions weaken this safeguard:

* The check that recognizes critical-path removals can miss some commands.
* The critical-path removal prompt can be turned off.
* Under the sandbox's auto-allow mode, some critical-path removals in inline scripts run without reaching the callback.

Since Claude has full system access in this mode, Rafael moves the job to a controlled environment where he trusts all possible operations.